Omar's export tool renders a 400 MiB SDK reference as a Claude Code plugin. The tool prints one absolute path and exits cleanly, yet the install still fails.

With a `command` plugin source in `marketplace.json`, Claude Code also checks the directory that the command prints. The install or update fails when it:

* has no plugin content at its top level, such as `.claude-plugin/`, `skills/`, `commands/`, `agents/`, or `hooks/`;
* is the directory Claude Code was started in, or one of its parents;
* is a UNC network path, on Windows;
* is larger than 256 MiB or has more than 20,000 entries, in copy mode.

Copy mode is the default, so Omar hit the size limit. Setting `"mode": "link"` loads the files in place without size limits, provided the directory stays where it is while the plugin is installed. Claude Code refuses link mode on Windows.